**AWS Secrets Manager config for self-hosted Managed Agents?**

*Want vault credential secrets in AWS, not the server's database. What's the YAML?*

Add a `secret_store` block to the settings file of your self-hosted Claude Managed Agents server. For AWS it takes a type, a region and a prefix:

```yaml
secret_store:
  type: aws_secrets_manager
  region: us-east-1
  prefix: cma-server/prod/
```

The `type` value `aws_secrets_manager` selects AWS Secrets Manager. Here `us-east-1` and `cma-server/prod/` are example values. The prefix is a name prefix that you reserve for this server, and the secret of each new vault credential is written beneath it while the database stores only a reference. Settle on `region` and `prefix` early, since changing either one hides previously written secrets from the server until the old value is back.